# Troubleshooting an Agent Skill That Underperforms

These entries cover Agent Skills, the instructions an agent loads from `SKILL.md` on activation. Start by running the skill on real tasks, since a first draft usually needs refinement. Read the execution traces (the record of steps the agent took) as well as the final outputs.

**The agent tries several approaches before one works.** The instructions are probably too vague. Wording like "follow best practices for authentication" or "handle errors appropriately" is typical of a skill that an LLM generated from general training knowledge alone, with no domain-specific context. Such a skill lacks the API patterns, edge cases and project conventions that would give it value.

**The agent performs steps unrelated to the job.** Look for instructions that don't apply to the current task, because the agent may follow them anyway.

**Time is wasted where the skill lists alternatives.** Presenting too many options without a clear default is another common cause of unproductive steps.

**Several skills load for one task.** They may be scoped too narrowly, which risks overhead and conflicting instructions.

**The skill is hard to activate precisely.** That is the symptom of a scope that is too broad.

**You are unsure what to change.** Feed all the results from the runs back into the creation process, not only the failures. Then ask what triggered false positives, what was missed and what could be cut.